A branch with a random-word name can appear when a new cloud session on a repository starts before a descriptive branch name is ready. This follows from a change to Claude Code on the web listed in Claude Code 2.1.334: new sessions of this kind stopped holding their start until the descriptive name was available.